Say an organization has registered several encryption keys with Anthropic and wants new Claude Platform workspaces to use exactly one of them. It can name that key, or it can simply require a customer-managed key without saying which. Buckets work the same way: name one, or require customer-owned storage in general. Whether Anthropic Human Review is on or off can be fixed too, using **Who reviews flagged cases?**. All of these choices belong to **Policy for new workspaces** in Enterprise Frontier Safeguards (beta).